**Reviewing a teammate's database credentials before an upgrade: what gets rejected?**

*Code review, self-hosted Claude Managed Agents. Short list please.*

The server starts after an upgrade from any release only if these hold:

- The username contains no `:`.
- The password sits in one of three places: after the username in a URL, in the `password` key, or in `PGPASSWORD`.
- No other value has `password=` embedded in it.
- In a `key=value` string, the password is in single quotes when another key follows `password` or `sslpassword`, and each quote or backslash inside it is escaped with a backslash.

For the password `blue\sky` followed by another key, the entry is written like this:

```text
password='blue\\sky'
```